An endpoint subscribed only to thread events gets no webhook for the end of a Claude Managed Agents session's primary thread. In the beta webhooks, `session.thread_terminated` is restricted to child threads that were archived or used up their retries. To learn that the primary thread ended, that the whole session was archived, or that an unrecoverable error stopped the session, subscribe to `session.status_terminated`.